# Troubleshooting Notes: Defects That a Task 2 Model Review Should Catch

In Anthropic's anthropics/financial-services repository, Task 2 of the initiating-coverage skill closes its modeling workflow with Step 9, a ten-item Quality Check of the Excel financial model. The defects below correspond to items 6 through 10.

**Excel flags a circular reference.** Item 6 tells Claude to verify that none exist, and notes that Excel will flag them. The model-integrity standards allow no circular references.

**A projection cell contains a typed number.** Item 7 is a check for hardcoded numbers in projections. The integrity standards permit them only in the Assumptions tab.

**A link to another sheet is broken.** Item 8 verifies that all cross-sheet links work, matching the standard that every formula links properly across sheets.

**Revenue differs from one tab to another.** Item 9 tests that revenue totals tie across all tabs.

**The workbook is hard to read.** Item 10 is a review of formatting and presentation. The professional formatting standards spell out what is expected:

- consistent color coding in blue (inputs), black (formulas) and green (links to other sheets)
- clear headers and labels
- proper borders and shading
- named ranges for key cells
- grouped rows, so that parts of a sheet can be collapsed
- clearly labeled units, distinguishing $ thousands from $ millions

Two further integrity standards are tested by earlier items on the checklist. The balance sheet has to balance for all years, and switching between scenarios has to work properly.